Consider a member who attaches a covered file in a claude.ai chat, then decides not to send the message. The organization's AI security server still gets the file's details, since they are sent on attachment and not on send. Organizations should explain this to their members. The behavior comes from file checks, the Inference hooks feature in beta for Claude Enterprise that lets the server allow or deny uploads.